The smallest Claude model fits high-volume work whose outputs can be checked, and it does not fit long agentic loops. In Anthropic's runs it answered knowledge questions at a fraction of the cost per question of the model one tier below Claude Fable 5.1, with markedly lower accuracy. When choosing a model on the Claude API, that low price has to be read together with the accuracy it gives up.